Hundreds of half-finished wedding-planning threads sit in a database, each started on Claude Fable 5.1. The developer was going to keep the old model alive until every thread closed, fearing that a switch would lose what the model had worked out.

That workaround isn't required. A Claude Fable 5.1 or Claude Opus 5.5 conversation can continue on Claude Fable 5.2. Claude Fable 5.2 also reads Claude Fable 5.1's thinking blocks, so a thread that moves from `claude-fable-5-1` to `claude-fable-5-2` keeps its earlier reasoning.

One group of threads needs attention. Claude Fable 5.2 runs a prefix check on each request, which catches edits to earlier turns. If the app changed `system`, `tools`, or earlier messages during a thread, continuing it can return a 400 error saying that a `thinking` block is bound to a different conversation. Resending the same body won't clear it.